A newsroom's tools engineer inherits a weekly maintenance script for the Docker host that runs the paper's research agents. Disk space is tight, and he is about to add his usual cleanup line:

```bash
docker volume prune --all
```

He should leave it out. Never run this command on the Docker host of a self-hosted Claude Managed Agents deployment, because it deletes the files of live sessions that are between turns.

On Docker Compose, each session keeps its files in its own `/workspace` volume, and a sandbox stops when its session is idle, by default 1 minute after a turn. A reporter's session can be very much in use with no sandbox running at that moment. To examine space, `docker system df -v` shows each volume's size. The `.env` variable `CMA_SANDBOX_WORKSPACE_KEEP` sets how long idle sessions keep their volumes, in values such as `12h`.